A new contributor, Tomasz, keeps seeing protocol ideas for the Model Context Protocol (MCP) answered with short phrases such as "this X matters more than that Y," and he wants a checklist to run his own draft through.

The checklist already exists as the eight MCP design principles, each naming a value that is preferred over another:

1. Convergence over choice
2. Composability over specificity
3. Interoperability over optimization
4. Stability over velocity
5. Capability over compensation
6. Demonstration over deliberation
7. Pragmatism over purity
8. Standardization over innovation

They apply to Specification Enhancement Proposals (SEPs) and to extensions. The numbering is not a priority order, because conflicting principles are weighed against each other and not ranked. Tomasz can take his draft through all eight, noting for each one whether the idea supports it or cuts against it.